The `sql-queries` skill is part of the data plugin in Anthropic's knowledge-work-plugins repository on GitHub. Among its dialect references is one for Databricks SQL, which lists date/time functions, Delta Lake features and performance tips. After the dialect material comes a part headed "Common SQL Patterns", with five topics: window functions, CTEs (common table expressions) for readability, cohort retention, funnel analysis and deduplication. Each of the five is shown as example SQL.